**Tracing requests and handling refusals for Claude on Google Cloud**

To trace Claude calls made through a Google Cloud project, a developer can use API tracing or SDK tracing, the two OpenTelemetry features, and SDK middleware is available as well. On the refusal side, both streaming refusals and classifier refusals are supported. Server-side fallback, client-side fallback and fallback credit are beta features. So are the Safety Cases API and Enterprise Frontier Safeguards, including its form for customer traffic. The platform with this support is Claude Models on Google Cloud (Anthropic managed), on which Anthropic operates the Claude API.